Every Friday, Ines prepares release notes for a mobile game. She keeps her instructions for the job in a text file on her desktop and pastes them into her coding assistant each week. She would like that routine to live with the project instead.

Claude Code lets users build their own skills, alongside bundled skills such as `/simplify` and `/loop` that ship with the CLI. A custom skill is created by adding a file named `SKILL.md` inside a directory under `.claude/skills/`, following the pattern `.claude/skills/<name>/`, where `<name>` is the name she picks for the skill.

Ines chooses the name `release-notes`, so her file goes here:

```
.claude/skills/release-notes/SKILL.md
```

The instructions that she used to paste by hand become the content of that custom Claude Code skill.